**Q: Asked for auto-fix on my pull request. The request failed. Why?**

Check whether the GitHub pull request has the `claude-pr-steward-watching` label. If it does, PR Steward is watching it, and a request to auto-fix a pull request that PR Steward is watching fails. The two overlap: auto-fix works on failing checks and review comments in your own sessions, as you, while PR Steward does that work as the Claude GitHub App and bills your organization. You can stop PR Steward on that pull request by removing the label or commenting `@claude stop`. PR Steward is in public beta on Claude Team and Enterprise plans.